**The MCP authorization server's role in URL mode elicitation**

The MCP authorization server is the typical means of verifying who opens a link in URL mode elicitation, the Model Context Protocol (MCP) mode in which a server directs the user to an external URL for a sensitive interaction. According to the 2026-07-28 specification, the MCP server usually leverages it to identify the user through a session cookie or equivalent in the browser. This describes the typical approach to a verification that the server MUST perform before accepting information.